An engineering lead keeps his team's Claude plugins in a public gitlab.com project and wants them offered to the whole company. He adds the project as an organization plugin marketplace on their Enterprise plan and gets "Failed to create marketplace. Try again." Retrying changes nothing.

Visibility is the thing to check. Claude doesn't support public repositories as organization marketplaces, and on github.com and gitlab.com the synced repository must be private or internal. Once the project's visibility is private or internal, he can add it again in Organization settings > Plugins & skills.

Four hosts are accepted for a synced marketplace: github.com, GitHub Enterprise Server, gitlab.com and a self-managed GitLab instance. Any GitLab host, gitlab.com included, also needs a GitLab configuration in Organization settings > Git providers.